A film restoration lab's client tracks running frame-cleanup jobs in an in-memory dictionary. Its container restarts overnight, and on other nights the connection just closes mid-job with nothing in the error log. Either way, the morning shift can't tell which jobs were started or finished.

The lab uses Claude Managed Agents (beta) with async tools, where the client answers each tool call from an open event stream while the agent keeps working. That stream can drop, and the server can end it with no error after several minutes without an event.

The records need storage that outlives the client, such as the lab's database, written at two moments: the call's ID before the call starts, and the call's result before it is sent. When the stream ends, the client reconnects to the session, using those records to run each call only once.